**Simple tasks do not need reasoning tokens**

Simple classification, extraction and boilerplate generation come out no better when Claude reasons at length before answering. The extra reasoning only makes the response slower and spends more tokens. For that kind of work, developers on Claude Platform should skip extended thinking, the feature that generates a chain of thought before the final response. This advice matters for Claude Opus 5, where thinking is on by default.